**Q: If I set a Microsoft 365 connector tool to Always allow for our whole Claude organization, does Claude stop asking everyone before using it?**

Not for everyone. On Team and Enterprise plans, the organization-level **Always allow** hands the decision to members: they choose how Claude uses the tool, as far as your other settings and Anthropic's limits allow. Prompts can go away in two cases, though. In **Auto**, Claude can use the tool without asking. Also, for a member who had chosen **Always allow** for that tool earlier, Claude can stop asking right away once you make the change. Members remain free to pick something stricter for themselves.